Programmatic case checking means writing a short script that loads the entire case set of an eval, the scored test suite used to assess a Claude API application. It catches four kinds of problems: duplicates, skew, truncation and broken rows. The method is cheap, and it is exhaustive because no case is skipped. Set size does not limit it, so the same approach serves an eval of 80 cases and one of 8,000. It forms tier 1 of a case-set audit.